**How to make a first Skills request with the Anthropic Python SDK**

Skills are packages of instructions, executable code and resources that Claude loads for specific tasks. The Anthropic-managed `xlsx` skill, for example, produces Excel files. These steps follow the Claude Cookbook tutorial "Introduction to Claude Skills", published October 14, 2025, which uses Skills through the beta Claude API.

**1. Call the beta method.** Skills are named in a parameter called `container`, which exists only in the beta API. The request therefore goes through `client.beta.messages.create()`, not `client.messages.create()`.

**2. Send the request.**

```python
from anthropic import Anthropic

client = Anthropic(api_key=API_KEY)

response = client.beta.messages.create(
    model="claude-sonnet-4-6",
    max_tokens=4096,
    container={
        "skills": [
            {"type": "anthropic", "skill_id": "xlsx", "version": "latest"}
        ]
    },
    tools=[{"type": "code_execution_20250825", "name": "code_execution"}],
    messages=[{"role": "user", "content": "Create an Excel file..."}],
    betas=["code-execution-2025-08-25", "files-api-2025-04-14", "skills-2025-10-02"]
)
```

**3. Allow time for the call to finish.** Claude (here `claude-sonnet-4-6`) gets the prompt with the `xlsx` skill loaded and builds the workbook by executing code. The tutorial observed roughly 2 minutes for an Excel file with charts and formatting. Simple 2-slide PowerPoint presentations with charts took about 1-2 minutes, and simple PDFs took about 40-60 seconds. A very complex document can run longer than any of these figures.

**4. Retrieve the file.** The response carries a `file_id` that identifies the newly created spreadsheet. Downloading it is a separate step that you perform with the Files API.